**Why your code keeps its own history when async tools run on a thread**

Storing the conversation locally pays off the moment the Claude Messages API can't continue a message thread (beta, `message-threads-2026-08-12`). Say the continue request, which sends only new messages, held an async tool's result and came back as 404 `thread_not_found`. Take your local history, add the result, and send everything with `"thread": {"type": "create"}`. Any result that would be valid on a request with no `thread` field is valid here as well. Keep the same handling in place afterward, because the new thread can expire like the first. This recovery step is called a replay.